**Q: I'm new to this. What goes in the request body when I update a Slack channel for Claude Tag?**

The body has one parameter, `settings`, which carries the settings you want to change. Its type is `BetaClaudeTagSettingsUpdate`. For the Claude API's beta Update Slack Channel endpoint (`POST /v1/organizations/claude_tag/slack_channels/{id}`), the skeleton of the JSON body looks like this:

```json
{
  "settings": {}
}
```

Your changes belong inside that object, not at the top level of the body. Since the update is partial, settings that you omit remain unchanged, while a setting sent as `null` is cleared so that the channel inherits it. Should any value be refused, nothing from that request is stored.